**Starting Code sessions through a launcher**

An organization on a third-party deployment that wanted Claude Desktop's Code sessions to start through the `processWrapper` launcher in Claude Code's managed settings gained that option on 2026-11-05. It worked on the device or an SSH host, but not for Cowork, WSL or Windows sessions, and providing the inference credential fell to the launcher. The key that turned this on, added in v4.23118.0, was `claudeCodeProcessWrapperEnabled`.